**Q: My understanding is that Zoom's Cobrowse SDK is its own standalone product with its own kind of app. Is that right?**

No. The Zoom Cobrowse SDK is a feature of the Zoom Video SDK, not a separate product. The cobrowse get-started guide in the Zoom plugin for Claude, published in Anthropic's knowledge-work-plugins repository, states this directly when it lists the requirements.

Two things are needed before getting credentials:

1. A Zoom Workplace account with SDK Universal Credit. The guide links to Zoom's page "Build platform - create or update account" at https://developers.zoom.us/docs/build/account/ for details.
2. A Video SDK app in Zoom Marketplace.

The Marketplace app is a Video SDK app because cobrowsing belongs to that SDK.